**Keeping required fields filled when upstream data is missing**

"No specific instructions provided" appears in results from the Ruby weather server of the Model Context Protocol (MCP) tutorial whenever the National Weather Service leaves out `instruction`. A missing description becomes "No description available", and a missing event, severity or `areaDesc` value becomes "Unknown". The output schema requires all five strings (`event`, `area`, `severity`, `description`, `instructions`), and the structured content has to conform to it. Ruby's `||` operator applies these defaults inside the `get_alerts` tool, where `properties` holds one alert's data:

```ruby
area: properties["areaDesc"] || "Unknown",
instructions: properties["instruction"] || "No specific instructions provided"
```